# Version reference for Code Mode in Claude Code

Code Mode is experimental and off by default. It lets Claude write JavaScript that makes several tool calls in one step. Several startup reasons and one hook behavior depend on the Claude Code version.

**v2.1.323.** A version older than this needs an update when the session reports `it isn't open to your account in this version` or `it isn't open to your account yet`. From v2.1.323 on, check your network connection, start again, and try another day if the reason remains.

**v2.1.326.** Updating to this version or later lets you keep agent teams on when you see `it can't be used together with agent teams yet`. To avoid updating, unset `CLAUDE_CODE_EXPERIMENTAL_AGENT_TEAMS`.

**v2.1.328.** On this version and later ones, code output no longer reaches `UserPromptSubmit` hooks, including hooks that an administrator sets in managed settings. Move such checks to a `PostToolUse` hook.

**v2.1.331.** Users of a cloud provider without a gateway update to this version or later to clear `it only works directly with the Anthropic API` or `it only works with the Anthropic API`. Gateway users follow the fix for `it isn't offered yet through a gateway or proxy` instead.

Updating also answers these reasons:

- `Anthropic has turned it off for now`: update, or start again later.
- `it doesn't yet work with the plugin` and `it doesn't yet work with an installed mod`: update to meet Code Mode's mods requirement. To stay on your version, run `/plugin` and disable each plugin named in the reason, or each mod you installed. A plugin that your organization turned on has to be turned off by your administrator.